A shopping agent compares appliance prices, and Claude runs server tools along the way. Its developer wants a guarantee that error recovery after a refusal never silently repeats that tool work.

Fallback credit recovery on the Claude API (beta header `fallback-credit-2026-07-01`) normally ends with a resend that drops the refusal's credit token. That tokenless retry would run server tools again, so it is added only when the refused response holds no `server_tool_use` or `mcp_tool_use` block. In Python, `attempts` is the list of message-and-token pairs to try:

```python
types = {block.type for block in response.content}
if types.isdisjoint({"server_tool_use", "mcp_tool_use"}):
    attempts.append((messages, None))
```

When such blocks are present, the steps stop at the last attempt that carries the token. If the API rejects it, the 400 error reaches the application. The shopping agent can then display the cost, or ask the shopper to confirm, before the tools run again.